A survey tool has sent a pile of free-text customer answers to Claude for tagging, all submitted together from PHP. Processing has finished, and the developer now wants to walk through the outcomes one by one. These requests went through the Message Batches API in the Claude API, where a batch is a group of message requests. The PHP SDK reads its results by iterating over `resultsStream()`, called with the batch's `id`.

```php
foreach ($client->messages->batches->resultsStream($batch->id) as $entry) {
    if ($entry->result->type === 'succeeded') {
        echo $entry->customID, ': ', $entry->result->message->stopReason, "\n";
    }
}
```

Each `$entry` carries the `customID` label of its request and a `result` describing the outcome. He runs this loop after polling `retrieve($batch->id)` shows `processingStatus === 'ended'`.